**Q:** Claude Desktop on Windows, per-user OpenSSH client. The error card's details show `%LOCALAPPDATA%` literally in the `ssh:` line. Meaning?

**A:** Claude Desktop rejected your `sshClientPath` value, the setting that names the SSH client it uses for SSH remote sessions. On the card "Ask your IT team to fix the configured SSH program", the `ssh:` line under **View details** is the one to read when there is no `Claude needs:` line, and seeing `%LOCALAPPDATA%` there signals a rejection. To learn the cause, open `ssh.log` in Claude Desktop's logs directory and find the last line that contains this text:

```
sshClientPath begins with
```

Per-user paths that start with `%LOCALAPPDATA%\` require Claude Desktop 4.4212.0 or later. Earlier versions reject them, and every SSH connection on the device fails.